A freelance developer named Idris is helping a client for one afternoon. The client sent him temporary AWS credentials, and he doesn't want them saved in his `~/.aws` directory.

For Claude Code on Amazon Bedrock, he can export the access key as environment variables, which apply to the current shell only. In Bash or Zsh:

```bash
export AWS_ACCESS_KEY_ID=your-access-key-id
export AWS_SECRET_ACCESS_KEY=your-secret-access-key
export AWS_SESSION_TOKEN=your-session-token
```

PowerShell uses its own syntax:

```powershell
$env:AWS_ACCESS_KEY_ID = "your-access-key-id"
$env:AWS_SECRET_ACCESS_KEY = "your-secret-access-key"
$env:AWS_SESSION_TOKEN = "your-session-token"
```

Idris keeps the third line because his credentials are temporary, the only case where `AWS_SESSION_TOKEN` is required. Someone whose access key belongs to an IAM user leaves that line out. AWS warns against IAM user access keys for purpose-built software development or work with real data.